The onboarding script at a survey-analysis company creates a new record for every client it processes. The next client in the queue, a polling firm, already has an ID beginning with `uprof_` in the company's database, and the developer wonders whether to generate a second one.

That ID belongs to a user profile, the per-customer identity that a platform sends on every request it makes for an end customer. Under Enterprise Frontier Safeguards (EFS, in beta) on Claude Models on Google Cloud (Google managed), the standard steps for a new end customer create a profile and mark it as eligible in one call. When the end customer already has a profile, onboarding changes: the platform marks the existing profile as eligible instead of creating one.

The script should branch on whether a profile exists. Before sending requests, it retrieves the profile and checks that `programs.efs.status` is `active`.